**Q: For years I've started the assistant's reply with `{` to force JSON. Can I keep that trick, add a schema, and turn on citations for my research bot as well?**

No to both. Structured outputs in the Claude API (JSON outputs through `output_config.format`, and strict tool use through `strict: true`) are incompatible with message prefilling, which is what your opening brace is. Remove it and let the schema control the format.

Citations are incompatible too, and a request that combines them with structured outputs returns a 400 error.

Web search is a separate matter. On Claude Opus 5.6 and Claude Sonnet 5.6 it works alongside structured outputs, so your bot can search and answer in schema-shaped JSON, but that JSON carries no citations.